A test engineer comparing three sensor mounts would like the results as a file she can attach to a meeting invite, and she is surprised that the whole memo also shows up in the chat.

That is deliberate. The trade-study-report skill in the Claude for Manufacturing plugin tells Claude to print every document it produces in the reply, in full. The person reads the reply, and every delimited block and outbound check lives there, so "a document only on disk has been neither seen nor checked."

She can still have her attachment. Saving a copy as well is fine, as Word or Excel per `../../shared/replies.md`, but never as `.txt`. What the skill rules out is a file instead of the reply.